A company sells an invoice-processing product that customers run in their own cloud accounts. Some use AWS, some Google Cloud, and some Microsoft's cloud. The lead developer wants to standardize on one Claude model that all of them can reach.

Claude Opus 5 (`claude-opus-5`) is offered on five platforms:

- the Claude API
- Claude in Amazon Bedrock
- Claude Platform on AWS
- Claude Models on Google Cloud (Google managed)
- Claude in Microsoft Foundry

AWS customers therefore have two routes, Amazon Bedrock and Claude Platform on AWS, while Google and Microsoft customers each have one. The company's own hosted edition can call the Claude API directly. If the team also uses Dreams, which is a research preview, it can use Claude Opus 5 there too, since Dreams has supported that model since August 1, 2026.